A revised system prompt for an agent in Claude Managed Agents (beta) should be rolled out by editing the agent that already exists, so that its ID stays the same. The edit becomes a new version. A conversation opened yesterday continues on the version it began with, while a session created after the edit gets the new one, provided it pins no version. Where application code does pin one, a developer must point the pin at the new version. The SDK call that makes the edit is `agents.update()`.